A 31-day month exactly fills the ceiling for daily buckets in a Claude API usage report. Hourly buckets stop at 168, which is seven days' worth, and one-minute buckets stop at 1,440, which is 24 hours' worth. A bucket is one fixed interval of aggregated usage. These ceilings are the maximum limits for the `1d`, `1h` and `1m` granularities of `/v1/organizations/usage_report/messages`, the usage endpoint in the legacy Usage and Cost API for Claude Console organizations.